**`roles` and `default_role` rules for shared identity providers**

The `roles` list of a self-hosted Claude Managed Agents issuer entry needs strict handling when the identity provider has one `issuer_url` for all its customers. After pointing `groups_claim` at a claim whose values only your callers hold, list each value in quotes as a `group`, without `*` or `?`. Delete every other `roles` entry, and don't set `default_role`.